A limit reset, the offer that eligible Claude plans occasionally receive to restore usage, takes three steps to use:

1. Go to Settings > Usage in Claude on the web, Claude Desktop or Claude Mobile.
2. In the Limit resets section, click "Reset for free."
3. Click "Reset for free" again to confirm.

The reset can't be undone once it has been used.